**New to this dashboard. What do `remote`, `plist`, `parent` and the rest mean under `managed_settings.sources`?**

Those strings name where Claude Code got managed policy from, as reported in the `claude_code.managed_settings_resolved` OpenTelemetry event (Claude Code v2.1.274 or later):

| Value | Origin |
|---|---|
| `"remote"` | Server-managed settings, or settings delivered by a gateway |
| `"plist"`, `"hklm"` | MDM or OS-level policy |
| `"file"` | Managed settings files and their drop-ins |
| `"parent"` | Settings supplied by an embedding host |
| `"hkcu"` | The Windows HKCU registry value, when Claude Code selects it |

The array lists sources that deliver at least one policy key, with the highest priority first. It is useful for finding machines that run on a managed source you didn't expect.